**Permanently shutting off a Claude API key**

Sometimes an API key needs to be turned off permanently rather than paused. The Claude API's Organization endpoints offer an irreversible operation for that: once it has run, it cannot be reversed, whereas a disabled key can later be enabled again. The permanent operation is titled Revoke API Key, and it is a `POST` to the key's `/revoke` path:

```
POST /v1/organizations/api_keys/{api_key_id}/revoke
```